Switching a data control on or off, or changing the encryption key or storage bucket set for a region, is done with a POST request that carries the Google Cloud project's number in its path:

```
POST /v1/organizations/providers/google/projects/{project_number}/data_controls
```

Any control or region that the request leaves out remains unchanged, so a change to one region's bucket does not alter the regions that were not included. This beta Claude API endpoint, which concerns Claude on Google Cloud's Agent Platform, is named "Update Google-Managed Project Data Controls".